A tooling engineer at an e-commerce firm is writing a small log parser. It reads responses that come back when a job for a self-hosted Claude sandbox is confirmed as received, and he needs to know which fields identify the job and where it belongs.

The beta Acknowledge Work endpoint of the Claude API, `POST /v1/environments/{environment_id}/work/{work_id}/ack`, returns a `BetaSelfHostedWork` object, which represents one unit of work in a self-hosted environment. Three fields answer his question. `type` is always `"work"`, so the parser can recognize the object. `id` is the work identifier and looks like `work_...`. `environment_id` identifies the environment that the work belongs to and looks like `env_...`. Keying log lines on `id` and grouping them by `environment_id` covers his goal. The SDK and CLI worker normally makes this call automatically.